Priya leads a small corporate development team whose valuation method lives in several Python scripts plus a page of notes. She assumes that teaching Claude this method means squeezing everything into one block of instructions, and the calculations are far too involved for that.

A custom skill fits her case. Custom skills are packages of specialized expertise that a team creates to teach Claude its own workflows, and a single skill can hold multiple files with complex calculations. The Claude Cookbook notebook "Building custom Skills for Claude", published October 15, 2025, demonstrates this with the Financial Modeling Suite, its most advanced example, built for valuation and risk analysis. Priya can follow that pattern by keeping her scripts together in one skill folder, uploading the folder as one custom skill through the Skills API, and referencing the returned skill ID in her message requests.